**Q: Is there an import step? I provisioned an environment from an SDK script and an agent with `ant beta:agents create`, and I want `ant apply` to take them over.**

It can't take them over. The Anthropic CLI's `ant apply` (`ant` 2.18.0 or later) cannot adopt a Claude Managed Agents resource that was created another way, whether in the Console, with `ant beta:agents create`, or with an SDK. A file describing your existing agent or environment makes `ant apply` create a second one.

You can still use the originals from managed files by writing their IDs (`agent_01...`, `env_01...`) instead of paths. The original agent can be changed with `ant beta:agents update --agent-id ... --version N`, and you keep track of the IDs yourself.